**Q: Set Up Slack Channel on a group DM: sometimes 200, sometimes 400. What decides it?**

Two things decide it: whether the group direct message is already set up, and whether you send settings. In the Claude Tag API (beta, Claude Enterprise only), a setup request can't bring a group direct message in, so one that isn't set up returns `400`. Claude's use in the conversation is what sets it up. Once it is set up, a request with no settings object returns `200`, behaving as a read. Include settings in the setup request and you get `400` again. Since a group direct message's Slack ID has the same form as a channel's, check the error message to confirm the cause.